**Short list, please: which situations make multi-model worth even a trial when cutting Claude app costs?**

Three documented cases justify a task-shape preflight, the check that comes before testing a team of models in an eval-driven cost-reduction search. The executor is the model that carries out the work.

- The executor is constrained to be a cheap or non-Claude model.
- The executor is genuinely weak.
- The task produces a visible artifact that can be checked.

Matching one of these earns the idea a preflight and does not guarantee a win. The team must still beat the cost and score that a single model reaches by adjusting effort. If none of the three describes your app, the usual answer is one strong model at the right effort.